**Q: Am I right that the Content Writer Skills - Automations.app plugin for Claude is basically just a blog post generator?**

No, original blog drafts are only one of the jobs it covers. According to its listing in the Claude marketplace, the plugin's 16 Agent Skills span planning work such as research briefs, article outlines and editorial calendars, and drafting work such as blog posts, tutorials, product and landing copy, and case studies. They also cover work on text that already exists: evidence checks, substantive editing, SEO rewrites, repurposing, accessibility, localization and content updates.